`scope_id` is the `files.list` filter that limits a Files API listing to the files of one Claude Managed Agents session. Using it requires the `managed-agents-2026-04-01` beta header, since Managed Agents is in beta. The Anthropic SDK namespace `client.beta.files` does not add that header, so the developer must supply it. This is an exception to the rule that the Files API needs no beta header.